A stall is one possible result of rolling self-hosted Claude Managed Agents back to 0.18.0 or an earlier release. It can occur when the deployment sits behind PgBouncer at version 1.26 or newer with transaction mode in use. Moving PgBouncer out of transaction mode is the step that belongs in your rollback plan for this case.